**Do you need refresh tokens at all?**

Start from one question about your back end: whose credential goes on billed Claude requests? If the answer is always the credential of the operator service account, the non-human account allowed to bill your linked customers, you can skip refresh tokens. If requests carry customers' own access tokens, whether some of them or, by your choice, all of them, you need refresh tokens. In the beta Linked billing feature of Claude Platform, that answer sets the **Offline access** switch: off in the first case, on in the second.